Given a fixed amount of effort, a large number of automatically graded test cases reveals more about a model than a handful that a person grades with care. An eval set also gets rerun repeatedly, which means routine grading cannot depend on someone being there to do it. Claude Academy's Introduction to Evals course turns these two observations into design rules: favor volume over polish, and automate the grading.